A product owner at a logistics startup hears from her engineer that their plugin is "with a person at Anthropic now." She wants to know what that person is looking at and where the verdict will show up.

The plugin's page in the Claude directory developer portal, at claude.ai/directory/manage, shows the status **In review**. For a plugin bundle, this means an Anthropic reviewer is checking the listing, and Anthropic is the one who acts next.

Two details on that page help her. When the version was held, the card under the status names the category it is held for. Once the reviewer decides, the decision appears on the plugin's page too. Review time isn't fixed, so she checks that page for the outcome.